# From search to enforcement: the path of a Brand Voice discovery report

In Tribe AI's Brand Voice plugin for Claude Cowork, the discovery report is the structured summary of brand materials found on a company's connected platforms. The discover-brand skill sets out its path in sequence.

**Stage 1: the agent searches and ranks.** The discover-brand agent runs searches, triages sources and fetches the top ones. Two reference files hold the detailed patterns and algorithms. Queries for each platform, query patterns by platform and coverage tips are in `references/search-strategies.md`. Definitions of source categories, the weights of the ranking algorithm and the criteria for triage decisions are in `references/source-ranking.md`.

**Stage 2: the report comes back.** The discover-brand agent returns its report via the Task tool, the same tool that launched it.

**Stage 3: the user picks a direction.** Once the report has been presented, the skill has Claude offer four options, which are to generate guidelines now, to resolve open questions first, to save the report, or to expand the search.

**Stage 4: the report feeds guideline generation.** Claude is told to pass the report directly to the guideline-generation skill as structured input. This replaces the need for users to gather sources manually.

**Stage 5: enforcement picks up the guidelines.** The plugin's brand voice enforcement validates AI-generated content against brand guidelines. The skill states that once guidelines are generated from discovery, enforcement uses them automatically.